**Q: For Claude API eligibility lists, I've been treating `size_bytes` as the number of bytes sent when the transfer is compressed. Is that what it measures?**

No. `size_bytes` belongs to the `BetaEligibilityListFile` object in the beta User Profiles area, and that object gives the length and hash of an eligibility list version's file itself, not of a compressed transfer. It has two fields:

- `size_bytes` is the file's length in bytes, a number in int32 format.
- `sha256` is a string holding the SHA-256 of the file's bytes, written as 64 lowercase hexadecimal characters.

When you check a downloaded copy against these values, measure and hash the file rather than a compressed transfer of it.